**Needing Office files without writing the know-how yourself**

Elena is a freelance developer whose client, a real estate agency, wants listings turned into Word documents, spreadsheets, slide decks and PDFs. She has started drafting her own instructions for each file format and wonders whether that work already exists.

It does, in the form of Anthropic-managed Skills. Claude Skills are packages of instructions, code and resources, and the Anthropic-managed ones are pre-built and maintained by Anthropic. Examples are `xlsx`, `pptx`, `pdf` and `docx`.

In the beta API of the anthropic Python SDK, as shown in the October 14, 2025 Claude Cookbook, she references one through the `container` parameter of `client.beta.messages.create()`:

```python
container={"skills": [
    {"type": "anthropic", "skill_id": "docx", "version": "latest"}
]}
```

The request must also include the code execution tool and the `skills-2025-10-02` and `code-execution-2025-08-25` betas, with `files-api-2025-04-14` for downloading files.